**Q: What kinds of tools does Anthropic's product-management plugin connect to?**

The product-management plugin in Anthropic's knowledge-work-plugins repository includes MCP connections, its links to outside tools and their data, in seven categories:

- Chat: Slack
- Project tracker: Linear, Asana, monday.com, ClickUp, Atlassian
- Knowledge base: Notion
- Design: Figma
- Product analytics: Amplitude, Pendo
- User feedback: Intercom
- Meeting transcription: Fireflies

Each category supplies a different kind of context for product work, such as ticket status from the project tracker or usage data from product analytics. The plugin's README recommends connecting project management and communication tools for the best experience, and users who leave them unconnected provide context manually. Alternative tools for each of the seven categories are listed in the plugin's CONNECTORS.md file.